**Debugging diary: an afternoon with a Ruby cost script**

The script in this fictional diary calls the Usage and Cost Analytics API through the Ruby SDK to break spend down by project tag. That report is a beta feature, and its header is `analytics-usage-cost-2026-08-24`.

**1:10.** The request returns `400`. Before reading further, I update the SDK to its latest version, which is the first step for SDK and `ant` CLI users with errors or odd rows.

**1:25.** Still `400`. My filters hold 26 tag values, and more than 20 in total is rejected. I send 13 per request.

**1:50.** I add more grouping and get a new `400`. This message states the grouping limit that I broke, so I change the request to fit it.

**2:15.** Rows arrive, yet `tags` is `nil` on all of them. While trimming, I dropped the tag from the group-by, and `tags` stays empty unless the request groups by a tag. `claude_project_id` works the same way: it's `nil` everywhere unless I group by it.

**2:40.** `tags` is populated now, but my lookup finds nothing. I print one row and see that my key is spelled differently. Rows use the stored spelling of the tag key, so I copy that.

**3:05.** A few rows are still blank. With grouping and spelling ruled out, I turn to the expected reasons that some rows have no project or no tag value.

**Note for teammates.** My `nil` checks don't carry over as written. Python returns `None` and Java `Optional.empty()`. Go returns `""` for `ClaudeProjectID` and `nil` for `Tags`. The project field is `claudeProjectId` in Java, `claudeProjectID` in PHP and `ClaudeProjectID` in C#, where tags are `Tags`.